No separate integration work and no agent per product: these are the two claims Anthropic makes about how data loss prevention policy can be enforced across Claude Enterprise. In Anthropic's description, one enforcement layer reaches every Claude Enterprise surface, with chat, Claude Code and Claude Cowork among those it names. That layer is inference hooks, announced for Claude Enterprise customers in beta on August 5, 2026.